**`CLAUDE_CODE_AUTO_MODE_SERVER=0` and auto mode's classifier**

`CLAUDE_CODE_AUTO_MODE_SERVER`, set to `0`, opts out of a default that Claude Code 2.1.282 introduced on September 24, 2026. In that release, auto mode, one of Claude Code's permission modes, was changed to use the server-side classifier by default under two conditions: a direct Anthropic API connection, with telemetry turned off.

```
CLAUDE_CODE_AUTO_MODE_SERVER=0
```